Priya runs operations at a twelve-person architecture studio. The studio relies on only a few online tools, and she wants its AI agent to reach those few without taking on a bundle of integrations that nobody uses.

The GitHub repository anthropics/claude-tag-plugins is organized to allow this. It holds plugins for @claude (Claude Tag) that connect the agent to common SaaS services, meaning software that a company uses as a hosted online service. Each service is its own plugin, so a workspace can connect exactly the services it uses. If Priya's studio keeps files in Google Drive and tasks in Asana, she picks the google-drive and asana plugins and leaves the others uninstalled. Adding another service later means installing that service's plugin.